The analyzer agent in the skill-creator plugin has four prohibitions when it analyzes benchmark results. It is told not to suggest improvements to the skill, because that belongs to the improvement step and not to benchmarking. It is told not to make subjective quality judgments such as "the output was good/bad", not to speculate about causes without evidence, and not to repeat information already in the run_summary aggregates of benchmark.json.